A mobile-app release agent has made twelve tool calls. Eight were quick changelog and config reads, and four started device-farm test suites that reported back as still in progress. The developer's own tally says twelve, and automatic cleanup of old output begins later than that tally predicts.

The agent uses tool result clearing, the `clear_tool_uses_20250919` strategy in context editing (beta on the Claude API, header `context-management-2025-06-27`), with its `trigger` expressed in `tool_uses`. The test suites are async tools, and the app answered those calls with `status: "running"`. The strategy doesn't count such a call toward a `trigger` in `tool_uses`, and it doesn't count it toward `keep` either. Only the eight ordinary calls are counted here.

Both values should be chosen with the ordinary calls in mind. The four async calls and their results are never cleared, and their tokens stay in the prompt.